**The Frontend Design Plugin**

Frontend Design is a plugin in the Claude marketplace, found at claude.com/marketplace/plugins/frontend-design. Its listing gives it the one-line description "Frontend design skill for UI/UX implementation," where UI/UX stands for user interface and user experience. The listing showed an install count of 1,134,112.

The plugin's stated purpose is to generate distinctive, production-grade frontend interfaces that stand out from generic AI-generated designs. According to the listing, it enables Claude to write polished code with four qualities: bold aesthetic choices, distinctive typography and color palettes, high-impact animations, and visual details that are aware of their context.

Order of work is central to the method. Before any code is written, the plugin establishes a design framework, which consists of three things it identifies:

1. The purpose of the interface.
2. The audience for the interface.
3. A specific aesthetic direction. The listing names brutalist, maximalist, retro-futuristic, luxury and playful as examples and leaves the list open to others.

Alongside what it aims for, the plugin is defined by what it leaves out. It intentionally steers away from common patterns, and the listing cites three of them: generic system fonts, predictable purple gradients, and cookie-cutter components. The avoidance is described as deliberate, and it accompanies the plugin's goal of producing interfaces that look different from generic AI-generated work.